A logistics software company runs its shipment-tracking agent on several clouds, depending on the customer. The team wants to tell Claude how many tokens a multi-step investigation may use, and needs to know whether the same capability exists everywhere it deploys.

The fitting feature is task budgets, an advisory token allowance that Claude paces itself against across an agentic loop of thinking, tool calls, tool results and output. It is in beta on each of these platforms:

- Claude API
- Claude Platform on AWS
- Claude Models on Google Cloud (Anthropic managed)
- Claude Models on Google Cloud (Google managed)
- Microsoft Foundry

Requests need the beta header `task-budgets-2026-03-13`. With the Anthropic Python SDK, the team supplies it through the `betas` argument of `client.beta.messages.stream`, alongside a `task_budget` object in `output_config`:

```python
betas=["task-budgets-2026-03-13"]
```